**"Trim it": two direct cuts to input**

Trimming is a way to reduce input tokens on the Claude API, and two of its forms are direct cuts. One is deleting the parts of the prompt that the task does not use. The other is sending images at the resolution the task needs. Both give the model less to read, which matters because each uncached input token adds to time to first token. They also change what the model sees, so an eval should decide whether each cut stays.